**Questions and answers on the limits of Claude Code's privacy mod**

*How does the mod decide to refuse?*
Its `tool.check` hook reads each tool call and makes two word matches over the whole text. One looks for the signed-in account's email address, in any letter case or percent-encoded, and the other for a word that declares who is calling. The lack of a parser is deliberate and keeps the test simple.

*Is every "From" such a word?*
No. A `From` header counts through `FROM_FLAG`, written `-H "From: ..."`, or through `FROM_KEY`, a quoted `"From"` key that comes after the word `headers`. That condition lets a mail API's body pass.

*Does it read every script that a shell line names?*
It reads none on a line that only touches files, where each command begins with git or another bare `TOUCH_WORDS` entry, such as `gh`, `cat`, `sed`, `mv`, `chmod`, `Get-Content`, a linter, a formatter or a test runner. Plain `VAR=value` assignments and one `python -m`, `uv run`, `npx` or `bunx` may come first. The exemption is lost by a backtick, `$(` other than `$(cat <<`, `<(`, `>(`, `@(`, `<<<`, a separator on a heredoc's opening line, a quote or `<<` in a comment, or in PowerShell a backslash right before `;`, `|`, `&`, `"` or a newline.

*Why are links not followed?*
The hook runs before any approval. It walks a script name's components from the working directory with `$.fs.list` and opens a plain file only if no component is a link. A process already writing the folder could swap a link in between, and that isn't covered.

*What if the file can't be read?*
A missing file, one over 4 MiB or a network path holds nothing, so the call continues. When the engine could not hold the file as its rules checked it (`UNHELD`, `RULES_MOVED`), the call is refused.